**Q: I have a list of people to sign up for a Zoom webinar. Do I have to add them one call at a time?**

You don't. The Zoom Meetings API has a batch registration operation, `POST /webinars/{webinarId}/batch_registrants`, whose operation ID is `addBatchWebinarRegistrants`. The reference in the Zoom plugin of Anthropic's knowledge-work-plugins repository also lists these registrant operations:

```
GET    /webinars/{webinarId}/registrants                 webinarRegistrants
POST   /webinars/{webinarId}/registrants                 webinarRegistrantCreate
GET    /webinars/{webinarId}/registrants/{registrantId}  webinarRegistrantGet
DELETE /webinars/{webinarId}/registrants/{registrantId}  deleteWebinarRegistrant
```

On the collection path, GET lists the registrants and POST adds one. On the path ending in `{registrantId}`, GET fetches a single registrant and DELETE deletes that registrant. The batch endpoint sits directly under the webinar, beside `/registrants` and not beneath it.